A linked workspace is how a platform uses a customer's own bucket with Enterprise Frontier Safeguards (EFS). The platform links the workspace to that one customer alone and sends the customer's Claude traffic through it. The workspace has the customer's bucket attached, along with the customer's key if they have one. Review of that customer's Safety Cases, readable EFS records in the bucket, falls to the customer's own team.